The solo founder of a sheet-music practice coach for music schools has never organized her Claude organization into workspaces. Setup now asks her to name one for her app, and she fears that she must first build a new one and add her server's account to it.

She already has a valid choice. Her app uses Linked billing, the Claude Platform beta that lets schools pay for Claude usage through their own Claude organizations. Its default workspace is where requests with a customer's own access token run. Two conditions apply: the workspace isn't archived, and the operator service account, the account that bills customers, is a member of it.

Every service account is a member of the organization's built-in workspace named **Default**, so that one can always be selected. Once a school is linked, she must not archive whichever workspace she picked.